**`scope` vs `aud_tenant` in a `wag` credential: what does each control?**

Both are optional fields on the credential type for workload authorization grants, a request-only beta in Claude Managed Agents.

`scope` lists the OAuth scopes to request, separated by spaces, such as `tickets:read`. It is only a request: the MCP server's authorization server determines which scopes are granted. Without `scope`, the authorization server either applies its default scope or refuses the request.

`aud_tenant` identifies your account on the authorization server, such as `acme-prod`. Set it when the server requires one, typically because you hold several accounts there.

```json
{
  "type": "wag",
  "mcp_server_url": "https://mcp.example.com/mcp",
  "scope": "tickets:read",
  "aud_tenant": "acme-prod"
}
```